**Timeline: How Ask Aya Came About**

Ask Aya is an AI support tool for domestic workers, built on Claude by the National Domestic Workers Alliance (NDWA). These stages come from Anthropic's case study of the organization.

**Nineteen years before the case study.** NDWA was founded. Its work concerns the respect, recognition, and rights of nannies, house cleaners, and home care workers, and its community has grown to roughly 400,000 of them.

**The starting point.** NDWA asked 1,000 workers what problem to solve and whether AI should be involved at all.

**2024.** Members of NDWA's home care council traveled to San Francisco to meet technology companies. They carried their findings back to a national assembly, which ratified a set of core principles. Chief Strategy and Impact Officer Alistair Stephenson recalled one of them: "AI must enhance and not degrade the quality of work." He added, "Human-centered care must be at the heart of everything." The principles further required the tool to protect worker privacy, stay opt-in, and remain worker-governed.

**The beta.** Thirty-five English- and Spanish-speaking domestic workers tested Ask Aya. Of these testers, 93% applied its advice, 25% negotiated a pay increase, 61% said they felt more influence over their pay, and 50% felt more prepared to resolve conflicts with an employer.

**March 2026.** Ask Aya launched. It had about 2,200 users at the time of the case study.

**Planned.** A larger rollout was planned. NDWA's goal is to reach 10% of the domestic workforce, which the Economic Policy Institute estimates at 2.2 million people, most of them women and many of them immigrants.